Evaluators of grants and proposals work against a scoring sheet, and they often work fast. A response that repeats the exact wording of a criterion lets them find the match, and one drafting guide regards this as basic courtesy to the reader, with no trickery involved. That guide is the drafting reference of the grant-rfp-writer skill in Anthropic's Small Business plugin, and the instruction it gives Claude is "Mirror the evaluators' language." Its sample phrase worth reusing verbatim is "demonstrated experience with occupied-facility work."